"Tank 4 filter replaced," one aquarium maintenance agent writes in its notes. A moment later a second agent, running at the same time, reports that the filter is still due. Both sandboxes run on the aquarium's own hardware, and the developer expected shared notes to update instantly.

The notes are a Claude Managed Agents memory store (public beta), a persistent collection of text documents. On a `self_hosted` environment the store is a synced local copy rather than a live mount. The SDK worker downloads each attached store to `/mnt/memory/<store-name>/` and reconciles it with the store on an interval.

Two consequences follow. A write becomes visible to other sessions only after sync, which explains the stale filter report. When the local copy and the store conflict, the conflict resolves in favor of the store, so a local edit can lose. The developer should not treat these files as instant coordination between concurrent sessions.